`advisor_20260301` is the tool type of the advisor tool, a beta feature of the Claude Messages API. It lets the executor (the model doing the task) consult an advisor model for strategic guidance. The executor goes in the request's top-level `model` field, and the advisor goes in the tool definition's own `model` field. This request fragment shows a supported pair:

```json
{
  "model": "claude-sonnet-5-6",
  "tools": [
    {
      "type": "advisor_20260301",
      "name": "advisor",
      "model": "claude-opus-5-6"
    }
  ]
}
```

An unsupported combination makes the API reject the request with a `400 invalid_request_error` that names the pair.